**`requestedAccessTokenVersion` for a Claude connector's MCP server URL**

`requestedAccessTokenVersion`, in the `api` object of a Microsoft Entra app manifest, sets the access token version. It matters when a Claude connector's MCP server URL is on a domain the tenant hasn't verified, such as a vendor's hostname or `*.azurewebsites.net`. While the registration issues v1.0 tokens, Entra by default rejects such a URL as an Application ID URI. Select **Manifest**, set the value to `2`, and select **Save** before adding the URL:

```json
"api": {
  "requestedAccessTokenVersion": 2
}
```

Every calling app then gets different tokens, so first confirm that all validating services, including the MCP server whoever runs it, accept v2.0.